**When I run the plugin-dev wizard for a new Claude Code plugin, does it just drop the files wherever I happen to be?**

No, it asks first. In Phase 4, Plugin Structure Creation, the `/plugin-dev:create-plugin` command from the plugin-dev plugin tells Claude to ask you, "Where should I create the plugin?" Three options come with that question: the current directory, `../new-plugin-name`, or a custom path that you supply. Before the location question, Claude determines the plugin's name, which the command says should be descriptive and written in kebab-case, meaning lowercase words joined by hyphens.